**Q: Why is the brief-section-drafter skill set up to ask me a question before it writes anything? I'd rather just get the draft.**

The answer changes what should be drafted. The brief-section-drafter skill, part of the litigation-legal plugin in Anthropic's claude-for-legal repository, tells Claude to ask before drafting: "Is this for a written submission or oral argument?" It treats the two as different crafts.

For a written submission, the skill calls for thoroughness: the draft should cover the points, develop the authority and anticipate the responses. Oral advocacy, which includes rebuttal, closing and argument, is described as strategic instead, and it concentrates on the 3-4 points that matter most.